An `mcp_tool_listing` block opens a response whenever the API fetched an MCP server's tool list for that request under the `mcp-client-2026-09-15` beta (Claude API, and Claude Models on Google Cloud (Anthropic managed)). There is one block for each server fetched, so `content[0]` may be a listing and reading code must skip past them. In Python:

```python
blocks = [b for b in response.content if b.type != "mcp_tool_listing"]
first = blocks[0]
```

The filter is for reading only; the assistant message is still sent back with its listings intact.